**During ai-governance-legal setup, do I need to list every AI system we have, and where does that list end up?**

You don't need the full list. The cold-start-interview skill offers to walk through 1-3 of your AI systems during setup. If you accept, it runs the Add flow and the classification walk-through from the plugin's ai-inventory skill for each system and saves the result here:

```
~/.claude/plugins/config/claude-for-legal/ai-governance-legal/ai-systems.yaml
```

The remaining systems can be added later:

```
/ai-governance-legal:ai-inventory add
```

If you decline the offer, or your jurisdiction footprint excludes the EU, the skill notes that in the config and moves on with the interview. The inventory can still be populated afterward.